`claudeAiImport` is a Claude Desktop managed configuration setting that includes the option `automatic3pImport`. In v20.12914.0 (2026-12-31), the option's behavior changed: with `automatic3pImport` on, project instructions copied from the computer's earlier third-party sessions were now used at once. The user did not review those instructions before they took effect.